# Errors or charges: how fallback credit fails

Fallback credit, in beta on Claude Platform, attaches a token to certain refusals. Presenting the token on a retry to another model avoids paying to cache the conversation a second time. When redemption goes wrong, the redemption mode determines whether the caller sees an HTTP error or a served response. The two modes are `strict` and `best_effort`.

Under `strict`, a token that fails its check produces a 400 error and nothing is billed. If redemption is unavailable, the error is a 529. Under `best_effort`, the API serves the retry at the normal price in both situations.

Some tokens require a continued response, meaning a retry that sends the refused `content` back so the new model carries on from it. If the retry omits that continuation, `strict` answers with a 400 error. `best_effort` serves the request, with the consequence that server tools run again and are billed again.

Choosing `best_effort` does not remove every error. A continued response whose token fails is a 400 error in `strict`, and it is also a 400 error in `best_effort` on models that reject prefill. A continued response for a request that can't be continued fails with a 400 error under both modes. For that reason, the `reason` value `continuation_excluded` is never returned, and client code has nothing to handle for it.

Because a `best_effort` retry can succeed without credit, the status code alone does not show what was charged. The `usage.fallback_credit` object, available with the `fallback-credit-2026-07-01` beta, reports the outcome and describes only the response that contains it. Streaming clients receive the object first in `message_start` and then again in the final `message_delta`.